Setting `hooks` in the Enterprise Admin Console JSON changes how Claude Code behaves on a computer that doesn't accept the organization's commands. On such a computer, Claude Code doesn't use the organization's connection. It also doesn't start there, unless the developer or the computer sets a provider. An administrator should check for these computers before adding the setting, which requires Claude Code 2.1.336 or later; earlier versions ignore it and keep using the connection.